Organizations that would rather reach Claude through their own cloud provider than through a Claude account have three platforms to choose from: Amazon Bedrock, Microsoft Foundry and Gemini Enterprise Agent Platform. Anthropic lists this choice as the cloud providers option among the "Stay in control" features on its Claude product overview, where using a Claude account remains the alternative.